The name attached to a Claude Managed Agents session file (beta) comes from the agent or the uploader, and the downloading application had no say in it. For that reason a C# client doesn't build its local path from `file.Filename`. It creates a directory for the session and names each saved file after `file.ID`:

```csharp
var outDir = Directory.CreateDirectory(Path.Combine("session_files", session.ID));
var path = Path.Combine(outDir.FullName, file.ID);
```

The `file` object is an item from the session's listing returned by `client.Beta.Files.List`.